**Do all failed Claude sign-ins get the same recovery screen?**

*Designing UI for our connector sign-up. When the call to `auth.claude.com` goes wrong, can I show one generic "oops" page?*

You need two screens, chosen by how your sign-in request (the one your server sends to `auth.claude.com` to learn who the person is) failed:

- **It returned `access_denied`:** show your login page and include a way to cancel. Cancelling redirects with `error=access_denied`.
- **It failed for any other reason:** offer to try again. If it still fails, redirect with `error=server_error`.

In both cases, keep the authorization request that Claude originally sent you. Those error redirects use its `redirect_uri` and `state`. Signing in with Claude is a beta service, and its behavior can change.